# Design note: preparing Windows devices for Claude Desktop on 3P

This note records the network and policy choices for rolling out Claude Desktop on third-party (3P) to Windows devices managed with Intune.

**Downloads.** The app needs two components from `downloads.claude.ai`: the VM workspace bundle and the Claude CLI binary. Our allow rule must cover the Claude Desktop application, since allowing browsers alone leaves the app blocked. These downloads follow the app's proxy settings. Where a proxy or secure web gateway inspects the traffic, files from that host have to reach devices complete and unchanged.

**Restricted networks.** Any network that can't permit these downloads gets the offline installer, which ships with both components. A Windows device that already has the standard package follows the procedure for replacing it with the offline package. Linux devices have their own procedure for switching packages.

**Virtual machine logon right.** Claude's virtual machine needs the group `NT VIRTUAL MACHINE\Virtual Machines` to have **Log on as a service**. Before rollout, we run the readiness check as an administrator on a device that our policy applies to and that has Virtual Machine Platform enabled. The same check works later on an affected device. Either of these results on the **VM service logon right** line is a failure:

* "SeServiceLogonRight not granted to S-1-5-83-0"
* "SeDenyServiceLogonRight is set for S-1-5-83-0"

**Granting it through MDM.** With Intune or another MDM, the group goes into the `UserRights/LogOnAsService` setting of Microsoft's UserRights Policy CSP, written as its SID with an asterisk in front:

```
*S-1-5-83-0
```

Microsoft lists that setting for Windows 11, version 22H2 with KB5053657 and later, and for Windows 11, version 24H2 and later, so device versions are checked against that list.